Fred, the Fireflies AI assistant included with the Fireflies connector for Claude, returns finished work, according to the Fireflies listing. That work can be an answer, a report, a brief, a follow-up draft or a PDF. The listing also says Fred acts when the user asks it to: it can send a message, book a meeting or update a record in a connected app.